**One exact serialization for each event**

A verifier of the beta Access Transparency transparency log hashes bytes, so the JSON that it builds from a Claude Compliance API Activity Feed event must match the logged entry, or leaf, exactly. Three formatting rules produce that match: put object keys in sorted order, emit no whitespace that lacks meaning, and escape strings only as far as necessary. Number formatting never arises, since a leaf contains no numeric values; the integer `transparency_log_leaf_index` is not part of it. This form is canonical JSON under RFC 8785.